Owen, a systems administrator at a university department, wants every claude.ai chat in the organization that changed since the start of March. He adds a filter on the update time but leaves the sorting at its default, unaware that the two settings are linked.

For org-wide queries to `GET /v1/compliance/apps/chats`, one of the Claude API's compliance endpoints, the time filter must match the sort key. An org-wide query is one without `user_ids[]`. Filters on `created_at.*` require `order_by=created_at`, and filters on `updated_at.*` require `order_by=updated_at`. Since `order_by` defaults to `created_at`, Owen has to set it explicitly:

```http
GET /v1/compliance/apps/chats?order_by=updated_at&updated_at.gte=2026-03-01T00:00:00Z
```

Had he wanted chats created since March, a `created_at.gte` filter with the default order would already match.